A recipe site's backend, built on Claude Opus 4.5, logs only "request failed: 400" whenever a call is rejected. The developer knows that the failing calls all supply the first words of the model's reply, but two different code paths do this and he can't tell what each one gets wrong.

The Claude API already reports the reason. Those first words are a prefill, an `assistant` message placed last in `messages`. On Claude 4.5 and earlier models, two prefill mistakes produce a 400 error: ending the prefill with whitespace, and setting `output_config.format` (structured outputs) in the same request. In each case the error's `message` states the cause.

Logging that `message` next to the status code separates the two paths. One calls for trimming the trailing whitespace, and the other calls for dropping either the prefill or `output_config.format`.